**Claude vision capabilities**

Claude's vision capabilities let a developer put images into the messages sent through the Claude API and ask Claude to analyze them. The requests can take many forms. A developer can ask for a description of what an image contains, a comparison of multiple images, a count of the objects in a picture, or a complex visual analysis task. Each image goes into the user message together with text that says what Claude should do with it.